**Troubleshooting: "bound to a different conversation" after switching to Claude Opus 5.6**

**Symptom.** Multi-turn Messages API requests that used to work now return this 400 error on Claude Opus 5.6.

**Meaning.** The request failed the prefix check, which compares what precedes a returned thinking block (`system`, `tools`, earlier messages) with what was there originally.

**Why the old model didn't complain.** The check doesn't run on Claude Opus 5, 4.8, 4.7, 4.6, 4.5, 4.1 or Claude Sonnet 5. On Claude Opus 5.5 and Claude Sonnet 5.5, an identical request might pass without error. Claude Sonnet 5.6 shares the Claude Opus 5.6 rule, and history has to remain unchanged across a model switch as well.

**What to inspect.**

- *An MCP server changed its tools.* With the MCP connector and no pinned list, this can fail the check. Pinning MCP tool lists is in beta.
- *Thinking blocks were moved or filtered.* Return all of them at their original positions, counting empty blocks and progress updates, the `thinking` blocks that carry text between tool calls.
- *The conversation predates the switch.* Blocks created earlier on Claude Opus 5.5, Claude Sonnet 5.5 or Claude Sonnet 5.6 are covered by the check. For conversations from Claude Opus 5, 4.8, 4.7, 4.6, 4.5, 4.1 or Claude Sonnet 5, an edit matters only once the history contains blocks from a model with preserved thinking, Claude Opus 5.6 being one.

**Confirming the fix.** Run the prefix check test against Claude Opus 5.6 to expose remaining edits. A pass on Claude Opus 5.5 is partial evidence, since that run covers neither progress updates nor MCP tool lists.